**Account-level OAuth and `me`**

In a Zoom account-level OAuth app, the `me` keyword in a REST API path resolves to the user who installed the app. The keyword is a substitute for `userId` or `accountId`. According to the API Architecture reference of the Zoom Plugin, a partner-built Claude plugin, account-level apps may use either `me` or a `userId` in their requests.